`claude purge` is the name that Claude Code 2.1.288 gave to the command formerly called `claude project purge`. The old name still works and prints a notice. `/autocompact` changed in the same release: it saves the auto-compact window per model, so that each model keeps its own setting when the user switches.

```
claude purge
```